Farah leads a pilot of the managed Claude app at an engineering company. She figures that having a few colleagues tap "Continue with Microsoft" will approve the app for the whole company, and since the firm may never write access rules for it, she hopes to avoid bothering the identity team.

That shortcut doesn't work with Claude for Intune, the managed version of Claude for iOS for Enterprise plan organizations. Every organization must have an admin in its Microsoft Entra tenant grant admin consent for the app before employees can sign in. Employees signing in with "Continue with Microsoft" does not grant this consent.

The consent does two things. It approves the permission that Claude for Intune uses to work with Microsoft Intune app protection, and it registers the app in the tenant so it can be selected in a Conditional Access policy. Farah needs an Entra admin before the pilot starts.